A ski resort's snow-report writer runs on a small cluster in the base lodge, and nothing in it answers requests from the internet. The developer assumes the network has to be opened up before pods can log in to the Claude API with their cluster-signed tokens.

Opening it is one option of two. In Workload Identity Federation (WIF), Anthropic validates the signature on each Kubernetes service account token using the issuer's JWKS, the cluster's set of keys. One of these must be true:

1. The issuer's JWKS endpoint is reachable from the public internet over HTTPS on port 443.
2. The JWKS is fetched from inside the cluster and registered in `inline` mode.

The resort's cluster suits the second path. The developer runs `kubectl get --raw /openid/v1/jwks` and pastes the keys into the federation issuer. With `inline` keys, updating the issuer after a signing key rotation is the developer's job.